On the train to a trade show, Delphine, a sales rep for a furniture maker, realizes she needs a product sheet and has only her phone. She also wants her manager to see it once it's done.

Claude Design covers most of this in the Claude app for iOS and Android. Delphine asks for the design in any conversation, puts the phone away, and checks back later for the result. She can then open the Artifacts tab to view the sheet full screen, and she can edit the design from the phone as well.

The one thing the mobile app won't do is change sharing settings. For that she needs Claude on web or desktop, so she plans to adjust who can see the sheet once she opens her laptop at the hotel.